How much will the sandbox add to the bill? A product manager at a trivia-game studio asks this about two features. One has Claude look up facts online and run code on the results. The other has Claude simulate scoring rules with code alone.

Both use the Claude API's code execution tool, and its pricing depends on what accompanies it. The tool is free when used with the web search or web fetch tools, which covers the fact-finding feature. Otherwise, each organization gets 1,550 free hours per month, and time beyond that costs $0.05 per hour.

If the scoring simulations consume 1,200 hours in a month and nothing else draws on the allowance, they cost nothing for code execution. At 2,000 hours, 450 hours are billable, which comes to $22.50. The allowance is per organization, so the studio's other projects share the same 1,550 hours.